**Does Claude Fable 5.2 need lots of re-explaining?**

According to one unnamed customer quoted on Anthropic's AI agents solutions page, it needed none in their work. "The model is in my head," the customer said, adding that Claude Fable 5.2 understood the intent behind every prompt they had given it and that they had not had to say "No, I meant…" a single time. They also reported that projects they had been pushing along with other models for weeks were finished and approved by teammates in a few days with Claude Fable 5.2, and that the humans reviewing its code had less to say. This is a single customer's report.